An attacker who can put credentials into an agent's prompt can have it reach the attacker's own account on any shared service the sandbox may contact, since permitting a host such as `github.com` or an object store opens all accounts there. Restricting paths to your own organization with a pattern like `/repos/<org>/**`, and granting write methods on shared hosts only beneath that kind of path, addresses this. The openshell-policy quickstart for NVIDIA OpenShell in anthropics/claude-quickstarts sums the point up for ceiling authors as "A host is not a tenant."